**We ran our own web-research eval on Claude through the Messages API and landed well under the published scores. Our chat settings work fine, so are the published numbers just inflated?**

Check your harness before drawing that conclusion. Harness configuration is a common reason third-party evaluations of Claude's agentic search come in below published results. Settings that work for chat say little here, because a handful of Messages API parameters have no real effect on short conversations and become critical once an agent runs 30+ tool calls across hundreds of thousands of tokens. The Claude Cookbook notebook from June 25, 2026, a Python harness that tests `claude-sonnet-5-5`, reproduces the DeepSearchQA and BrowseComp scores by configuring programmatic tool calling, server-side compaction (beta), and task budgets (beta). Compare your configuration against those pieces first.